A bakery chain's ordering agent consults a master supplier price list that only head office may change. The developer had planned to diff the file after every run and revert tampering. Claude Managed Agents (beta) handles this in a self-hosted sandbox when the list is a memory store (files Anthropic keeps and copies into the sandbox) attached with `access: "read_only"`.

The `write` and `edit` tools then refuse changes under the store's directory, and those tool errors are the only memory errors that reach the agent. Nothing from the directory uploads. The memory-store endpoints also reject writes made with the session's `secret`, its per-session credential.

`bash` is the exception. A shell command can still modify the local copy, because nothing blocks it in the sandbox. That edit never syncs, so head office's version is untouched, and the next remote change overwrites the local file.